Hannah's accounting firm put everyone on a Claude Team plan. The account she had signed up for herself, on the same email address, holds only old experiments. She wants it gone, and she doesn't want any of it carried into the firm's workspace.

The option for this is "Start fresh." It closes the personal Claude account and moves nothing into the Team or Enterprise organization. Hannah begins from her organization account, not the personal one, and goes to Settings > Account > Close your personal account, where she chooses "Start fresh."

The closure can't be undone, so she should be sure first. The setting won't show if her organization has turned on HIPAA readiness or customer-managed encryption keys (CMEK). "Start fresh" also isn't offered to Apple App Store subscribers until the App Store plan has ended.